After restricting a telematics key to the vendor's servers, the maker of a fleet-tracking agent assumes that the job of containing it is done. A reviewer asks a different question: within a request to those servers, where can the key end up?

On Claude Managed Agents these are two independent settings of a vault's `environment_variable` credential, whose placeholder is swapped for the real secret as requests leave the sandbox. `allowed_hosts` scopes which hosts a substituted request can target. The optional `injection_location`, shaped `{header: bool, body: bool}`, scopes which parts of the request receive the secret. It sits beside `networking` inside `auth`:

```json
"networking": {
  "type": "limited",
  "allowed_hosts": ["api.telematics.example.com", "reports.telematics.example.com"]
},
"injection_location": { "header": true, "body": false }
```

The location choice applies across all listed hosts, so both telematics hosts above get header substitution and neither gets body substitution.